**Our MCP host's certificate was issued by our company's own CA. Do I allowlist it first and sort out trust later on self-hosted Claude Managed Agents?**

Do it the other way around: trust first, allowlist second. When your own certificate authority signed the Model Context Protocol (MCP) host's certificate, save the authority's certificate as `ca.pem` and give it to your self-hosted Claude Managed Agents server. After that, allow the host in `mcp.allowed_hostnames` and apply that change.

How you hand over the certificate depends on the install. Kubernetes uses the ConfigMap named by `server.trustedCA.configMapName` in the server values file. Docker Compose uses the file named by `SSL_CERT_FILE` in `.env`.